To get from a written prompt to an on-brand motion video that can still be edited afterward, a Claude user can add a connector that places Claude inside their motion design files. Claude turns the user's ideas and context into a real animation, and the finishing happens in the design tool's timeline before export. This is the Jitter connector in the Claude marketplace, built for the Jitter motion design platform.